A mobile developer pulls a long cloud session down to his laptop and scrolls up, but the early messages are missing. Later he wants to clear Claude Code data and wonders how far the deletion reaches.

Claude Code 2.1.311 made both situations clearer. `/teleport` and `claude --teleport` now warn when a compacted cloud session loads from its last compaction. Compaction replaces earlier conversation with a summary, so the messages it summarized aren't in the local copy, which accounts for his gap. The same release changed `claude purge` to say that it deletes data only on this computer, not anything stored by Anthropic. Running it clears his laptop's data and leaves data stored by Anthropic untouched.